Whether an iOS app uses Zoom's Video SDK or its Meeting SDK is the question to settle first when running preflight checks on a Video SDK integration. The app should be a Video SDK custom session flow, with session events, not meeting semantics, driving its UI and state. A wrapper platform brings one more requirement: checking synchronization across the JS/native bridge. These points make up step 1, the integration surface check, of the Video SDK iOS 5-Minute Preflight Runbook in the partner-built Zoom plugin in Anthropic's knowledge-work-plugins repository.